The `ask` button in Claude Code's diff panel attaches one file's diff to your next prompt. It sits at the right of the file's name, above its diff, in the `Current` view that shows the working tree. After you click it, the button reads `asked ✓` until you send that prompt. Only one file's diff is held: asking about another file replaces the first. The panel opens with `/diff` in fullscreen rendering on Claude Code v2.1.287 or later.